**Unbound external keys and the Workspaces they fit**

A Claude API external key that is not bound to a user profile (the object that represents a customer) cannot be attached to any Workspace that has one. There is also no way to give the key a profile after creation. That makes the unbound form suitable for an organization's own key and wrong for any customer's key. A key ends up unbound when the beta Create External Key call is sent without `user_profile_id`.